**Decision guide: turning on local tools for Claude Code cloud sessions**

Local tools let a Claude Code cloud session run commands on the user's own computer. Four questions bear on whether to enable them.

**How mature is the feature?** When the Claude changelog from Anthropic announced it on November 30, 2026, the entry was labeled Beta, and the feature was in research preview on Pro, Max, and Ultra plans.

**Whom is it listed for?** The changelog entry gives Individual as the account type and Engineering as the department, with Desktop as the surface.

**Which settings have to be on?** Two are involved, and one depends on the other. The user enables “Let cloud sessions run commands here in auto mode” in the Claude desktop app and confirms the choice. That setting needs “Let your phone and claude.ai start sessions here” to be on first. A developer who wants to keep the phone and claude.ai setting off therefore lacks the prerequisite for local tools.

**Is running without a prompt for each command acceptable?** Auto mode is the mode in which cloud sessions go ahead with commands on the computer without asking every time. Anthropic states that this cuts down on permission prompts, and in the same sentence it warns that auto mode "doesn't guarantee safety." Someone who wants to be asked before every command that a cloud session runs on their machine does not get that in auto mode.